**Compartment ID** is the Claude Console field that shows a workspace's compartment ID on Claude Platform on AWS, the value that the sample key policy for a customer-managed encryption key (CMEK) asks for. It sits under **Encryption key** on the Data retention page at platform.claude.com/data-controls/retention. Pick the workspace in the dropdown menu at the top of that page, then copy the value. The Get Workspace endpoint exposes the same identifier under the name `compartment_id`.